Claude Opus 5.5, Claude Sonnet 5.5, and Claude Haiku 5.5 are the three models that support compaction with preserved thinking on every platform offering the beta. With it, thinking blocks can stay valid in turns kept after an API-written summary. The platforms are the Claude API, Amazon Bedrock, Claude Platform on AWS, Claude Models on Google Cloud (Google managed), and Microsoft Foundry, hosted on either Anthropic or Azure.